Halfway through comparing seed suppliers, a farm co-op's research assistant hit its spending cap and paused. The developer's instinct was to nudge it with "please continue," and that message was not accepted.

This is expected in Claude Managed Agents. When a session (a stateful interaction with an agent) reaches its budget cap, it goes `idle` with the stop reason `budget_reached`. In that state it does not take events that start new work, such as a fresh `user.message`. It accepts only settle events, which resolve work already in progress:

- `user.tool_confirmation`
- `user.tool_result`
- `user.custom_tool_result`
- `user.interrupt`

The co-op's backend can therefore still return a supplier lookup that was pending, answer an outstanding confirmation, or interrupt. New questions should be held back while the session is paused at its budget. A session's `budget` can be changed or removed through a session update.